An operations engineer at a publishing house maintains an internal manuscript-summarizing tool on Claude Platform on AWS. Preparing for the Enterprise Frontier Safeguards (EFS) beta, he hears that a record of Anthropic staff access comes with it. He hopes to try that record briefly, switch it off, and track its status in a spreadsheet.

The feature is Access Transparency, which records Anthropic personnel access to the data that it covers. A trial run isn't possible, because Access Transparency can't be turned off once it's on. On this platform, turning on EFS for a workspace or attaching a customer-managed key to it turns the feature on for that workspace.

To fill in his spreadsheet accurately, he asks the Anthropic account team, which can say which organizations and workspaces have Access Transparency.